**Decision guide: two ways to extend a campaign analysis in Claude**

After Claude has turned campaign data into an Excel dashboard, the next request depends on what is still missing.

**You need to know how your results compare with the industry.** Use Research, a Claude feature that can find industry benchmarks for comparing performance. Research works differently from a simple search, because Claude dives deep across all your connected tools and online sources. Plan for the wait, since the process takes a few minutes. The result is a thorough report with citations that you can verify.

**You want that comparison to draw on internal knowledge too.** Have multiple integrations connected when you run Research. More connected integrations give Research more context to work with, which lets Claude cross-reference your internal knowledge with external market data.

**You have the numbers you need, but the spreadsheet is hard to read or explore.** A follow-up prompt in the conversation is the fit here. Ask Claude to enhance the spreadsheet, and choose the addition by purpose:

| Need | What to request from Claude |
|---|---|
| Show patterns | Heat maps |
| Show larger trends | Charts |
| Filter the data easily | Dropdown menus |

Research adds outside information for competitive benchmarking, while the visual follow-up improves the presentation of the spreadsheet that Claude already built.